**`otlpAttrMaxChars`**

`otlpAttrMaxChars` is a configuration key in Claude Desktop on third-party (3P) that changes the content length limit of the OpenTelemetry export. It takes a number of characters from 256 to 15,000,000. The limit it replaces is 61,440 characters, the default length at which captured model responses, tool content, and request and response bodies are cut in the Claude and Code tabs.

```json
{
  "otlpAttrMaxChars": 200000
}
```

The key has no effect on `tool_input`, an attribute of the `toolDetails` capture category, which has smaller limits of its own.